Tracking IDs in the Zoom Meeting SDK for Web are identifiers that recognize users across sessions. The Meeting SDK Web reference in the partner-built Zoom plugin, part of Anthropic's knowledge-work-plugins GitHub repository, explains that a tracking ID lets an application identify the users who join Zoom meetings from it. The reference gives analytics and tracking as the purposes of this identification.